The thinking toggle in the Claude app normally controls whether Claude reasons through a problem before responding, but it doesn't appear for models where thinking is always on. In the app, thinking cannot be turned off for Claude Fable 5.2, Claude Haiku 5.5, Claude Sonnet 5.5, Claude Opus 5.5, Claude Fable 5.1 or Claude Opus 5. To make one of these models think less, choose a lower effort level.